`sandbox.allowNestedUserNamespaces` changes how far the Claude Code sandbox can be trusted. Once the key is `true` and sandboxed commands on Linux and WSL2 can create user namespaces, don't rely on any of the sandbox's restrictions to stop a malicious command. That includes protected paths and `credentials.files` entries, which declare credential files to shield from sandboxed commands. In auto-allow mode, the malicious command can run without a permission prompt. If your organization has a security team, check with them before you turn the key on. The setting requires v2.1.305 or later.